Showing an agent's reasoning, tool calls, and replies on separate labeled lines means handling three kinds of content in a Claude Messages API response. Reasoning lives in `block.thinking`, a tool call's arguments in `block.input`, and visible prose in `block.text`. Python code iterates over `response.content`, skipping thinking blocks that have no text:

```python
for block in response.content:
    match block.type:
        case "text":
            print(block.text)
        case "tool_use":
            print(block.input)
        case "thinking" if block.thinking:
            print(block.thinking)
```

The field that drives the branching is `block.type`, with the values `"thinking"`, `"tool_use"`, and `"text"`.